Building with Deepgram's speech, text and intelligence APIs starts with getting an API key. The README at third_party/Deepgram in the Claude Cookbooks repository says that the key is free and that free credits come with getting started. For both, it directs developers who are ready to begin to console.deepgram.com/signup, the signup page of the Deepgram Console.